# AWS roles and Google Cloud identities compared

Federated agent access in Claude Tag supports connections to both AWS and Google Cloud, which Claude uses from Slack channels under the organization's agent identity. Each cloud's connection names an identity and limits the hosts that the connection covers, but the accepted values differ.

**Naming the identity on AWS.** One field does the work. **Role ARN** holds a commercial-partition IAM role, `arn:aws:iam::<account>:role/<name>`. AWS GovCloud and AWS China roles fall outside what's supported, and an organization gets one connection per role.

**Naming the identity on Google Cloud.** There are two fields. **Workload identity provider** holds the full resource name of a provider that belongs to a workload identity pool, with the project given as a number:

```
//iam.googleapis.com/projects/<number>/locations/global/workloadIdentityPools/<pool>/providers/<provider>
```

Workforce identity pools have a similar name but aren't supported. The second field, **Service account to act as**, is optional. It takes an address shaped like `<name>@<project>.iam.gserviceaccount.com`, and it doesn't accept default compute or App Engine service accounts. When the field is blank, Claude calls Google Cloud as the federated identity itself.

**Limiting hosts.** On AWS the rule is a suffix: **Allowed AWS hosts** takes only names that end in `.amazonaws.com`, whether a specific one like `s3.us-east-1.amazonaws.com` or the wildcard `*.amazonaws.com`. On Google Cloud, **Allowed Google hosts** has three acceptable shapes: `googleapis.com` itself, a subdomain of `googleapis.com`, or a subdomain of `clients6.google.com`.